A developer maintains an editor plugin that suggests code completions, calling `claude-opus-4-7` with `speed: "fast"` to keep suggestions snappy. A colleague says the setting is harmless to leave in, since their own Claude Opus 4.6 service just slowed to normal speed when the option went away.

That experience does not transfer. The setting requests fast mode, which Anthropic deprecated for Claude Opus 4.7 on June 25, 2026, with removal set for July 24, 2026. Once it is removed, a request to `claude-opus-4-7` carrying `speed: "fast"` returns an error. Claude Opus 4.6 was handled differently: its `speed: "fast"` requests run at standard speed and standard rates with no error.

For the plugin, leaving the code untouched means failed completion requests after the removal date. The migration path is fast mode for Claude Opus 4.8, so the plugin should move its fast requests to that model.